An onboarding wiki at a ski-resort software vendor has a table with one row per Claude model and a column for upgrade reading. A new hire filling it in counted five models but found only four documents, and he flagged one as missing.

Nothing is missing. On the Claude Platform "Migration guides" page, which collects guides for moving to the latest Claude models from previous versions, one guide serves two models: Claude Fable 5.2 and Claude Mythos 5.2 are handled together. They are the only pair treated that way. Claude Opus 5.6, Claude Sonnet 5.6 and Claude Haiku 5.5 each get a dedicated guide. He therefore enters the "Claude Fable 5.2 and Claude Mythos 5.2 migration guide" in two rows and gives the Opus, Sonnet and Haiku rows their own separate titles.